More time for analysis and debate is the benefit attached to the research use of Claude at T. Rowe Price, the global investment management firm, in its September 10, 2026 announcement with Anthropic. The time is freed because investment professionals delegate a specific step, the synthesis of complex information. The product they ask to perform that synthesis is Claude Cowork.